**I'm new to this. A Glean search gave me a document ID and a short snippet. How do I get the whole text of the document?**

Send the ID to the `getdocuments` endpoint and ask for the content. The Glean API reference in the enterprise-search skill, part of Anthropic's claude-tag-plugins repository, gives this example:

```bash
curl -sS "${GLEAN_BASE_URL}/rest/api/v1/getdocuments" \
  -H "Authorization: Bearer ${GLEAN_API_TOKEN}" \
  -H "Content-Type: application/json" \
  -d '{"documentSpecs": [{"id": "12345"}], "includeFields": ["DOCUMENT_CONTENT"]}' \
 | jq -r '.documents["12345"] |
      if .error then "ERROR: \(.error)"
      else .content.fullTextList | join("\n")
      end'
```

`documentSpecs` names the document, and `includeFields` set to `["DOCUMENT_CONTENT"]` requests its full text. The jq filter looks up the entry under that ID in `.documents`. If `.error` is set, it prints `ERROR:` followed by the message. Otherwise it joins the text segments in `content.fullTextList` with newlines.